Five to ten tags is the recommended amount for making a Claude Code plugin discoverable and easy to categorize. Good candidates are common search terms and words drawn from functionality (`testing`, `debugging`), technologies (`typescript`, `docker`), workflows (`ci-cd`, `code-review`) and domains (`devops`, `data-science`), while repeating the plugin name is discouraged. This advice from Anthropic's plugin-dev manifest reference concerns `keywords`, an array of strings in `plugin.json`.

```json
{
  "keywords": ["testing", "debugging", "typescript", "ci-cd", "devops"]
}
```